Scrolling is how the owner of a brewery taproom chatbot looks for repeats in her test file. She pages through it, deletes any question that feels familiar, and hopes none were cut off mid-sentence. The bot uses the Claude API, and the file grows every week.

For an eval (a set of test cases with scoring), Anthropic's health checklist replaces the scrolling with a programmatic check, its tier 1. She writes a short script that loads every case and reports on the whole set. Such a script catches duplicates, skew (some labels or categories outnumbering others), truncation and broken rows.

The method is cheap and exhaustive, and it works regardless of set size, so the same script still serves when her two hundred questions become five thousand. Judging whether individual cases are well posed is a separate step, done by closely reading a sample of twenty to fifty.